The `/pre-meeting` skill in Anthropic's Claude for Financial Advisors plugin requires each further analytics read to be the analytics platform's own. A peer or model comparison is made against the closest-model match that the allocation read returns, or a model the advisor names. A wealth projection is reported as percentile bands simulated from forward assumptions and labeled a hypothetical range, never a forecast or a plan result. The planning platform's probability of success, where one exists, stays its own figure. If the platform has no such read, Claude is told to say so and leave it out.